A mobile developer, Amara, plans to call Claude through Google Vertex AI from inside her React Native app. Her project's Jest tests also run in the `"jsdom"` environment. She checks compatibility before adding the dependency.

Both plans meet a limit. The Anthropic SDK for Google Vertex (`@anthropic-ai/vertex-sdk`), the TypeScript/JavaScript library for this route, does not support React Native at this time. Jest's `"jsdom"` environment is likewise unsupported at this time.

For tests, the supported setup is Jest 28 or greater with the `"node"` environment, so tests that exercise the library should run there. Code that uses the library needs a supported runtime, such as a non-EOL version of Node.js 18 LTS or later.

Anyone interested in other runtime environments can say so by opening an issue on GitHub or upvoting an existing one.